**Rescanning a skill marked Not reviewed**

Sometimes Claude's skill and plugin security scanning on the Enterprise plan doesn't finish. The upload is then labeled **Not reviewed**, its banner says the scan didn't complete, and the member can't use it, because a new skill or plugin becomes usable only after its scan passes or ends in a warning. To run the scan once more, check the banner: if it includes a **Retry** button, select that button.